The `enabled` field of a `configs` entry switches a built-in tool off in Claude Managed Agents (beta) when it is set to false. `configs` is the array of per-tool settings on `agent_toolset_20260401`, whose tools are all on by default. This Python SDK call creates an agent on `claude-opus-5-6` with the toolset included and `web_fetch` disabled:

```python
agent = client.beta.agents.create(
    name="Coding Assistant",
    model="claude-opus-5-6",
    tools=[
        {
            "type": "agent_toolset_20260401",
            "configs": [{"name": "web_fetch", "enabled": False}],
        },
    ],
)
```